**`"2023-06-01"` or `"bedrock-2023-05-31"`? Version values for Bedrock in Rust**

Two version strings apply when a Rust program calls Claude 4.6 and earlier on Amazon Bedrock. `"2023-06-01"` goes with the `bedrock_mantle` module of the Claude API Rust SDK, and `"bedrock-2023-05-31"` is the value otherwise. Since there is no earlier Rust release to pin for these models, the string is sent on the call itself, as the `anthropic-version` header.

```rust
// on a call made through bedrock_mantle
.header("anthropic-version", "2023-06-01")

// otherwise
.header("anthropic-version", "bedrock-2023-05-31")
```